Thread events are how an advisor's guidance reaches an application in Claude Managed Agents. The advisor is a model, enabled in the agent's `multiagent` block, that the session's primary thread consults mid-turn, and its advice appears on the session's event stream. It is not delivered as `advisor_tool_result` blocks. Those blocks are the Messages API format, where the advisor tool (type `advisor_20260301`) places its guidance in the response. The advisor is in beta on both APIs.